Hana is a C++ student whose course project must make a Windows Zoom Video SDK app play its own audio into a session. She needs to know what class to write and which methods it must have.

The Zoom plugin's Send Raw Audio example, in Anthropic's knowledge-work-plugins repository, answers with a class named `VirtualMic` that inherits from `IZoomVideoSDKVirtualAudioMic`, the virtual microphone interface, and overrides four callbacks. Its header includes `zoom_video_sdk_interface.h` and uses the `USING_ZOOM_VIDEO_SDK_NAMESPACE` macro:

```cpp
#include "zoom_video_sdk_interface.h"

USING_ZOOM_VIDEO_SDK_NAMESPACE

class VirtualMic : public IZoomVideoSDKVirtualAudioMic {
public:
    void onMicInitialize(IZoomVideoSDKAudioSender* sender) override;
    void onMicStartSend() override;
    void onMicStopSend() override;
    void onMicUninitialized() override;
};
```

Only `onMicInitialize` takes an argument, the audio sender that Hana's code later uses to send samples. The other three mark the start of sending, the end of sending, and teardown.